**Starting fresh, branching, or picking up again in Claude Code**

When you want a new conversation in Claude Code, run `/clear`; the session you left stays stored, and `/resume` brings it back. To keep a session's history but continue under a different session ID, use the `--fork-session` flag. Working on several things at once is possible by running sessions side by side in separate terminals. To resume a session from the shell, run:

```bash
claude -c
```